# How Claude Code's model-switch checks differ by version

Support teams that see several Claude Code versions can expect different symptoms from the same bad model string. Three version boundaries matter.

**Before v2.1.200.** Claude Code saved a model string it didn't recognize, and the failure came on the next request as "There's an issue with the selected model". The check that now reports "is not a recognized model id" doesn't repair values saved in that period. When a stale model keeps reappearing, delete it from the places where the model is set.

**Before v2.1.260.** Picks made on a device connected through Remote Control weren't covered by the check. Claude Code applied the unrecognized string, and the next request failed. Later versions test the string locally. It has to be a model alias, a model that Claude Code lists or the user configured, or an ID that begins with `claude-`. Everything else, including the misspelling `claud-sonnet-5`, gets "is not a recognized model id". On providers other than the Anthropic API, or behind a gateway or custom `ANTHROPIC_BASE_URL`, only an empty string gets that error.

**Before v2.1.265.** The `/model` command turned down the alias spelling `opusplan[1m]` with `Model '...' not found`. Users on those versions can update Claude Code, or set the model in settings or with `--model`.

**Aliases newer than the install.** An alias that only a newer Claude Code version supports can also cause "is not a recognized model id". There are two ways past it: pass the model's full ID, or update from the shell.

```shell
claude update
```

The full ID isn't guaranteed to work, because the server can require a minimum Claude Code version for that model. To see what an account can use, run `/model` without an argument and pass an alias or ID from the picker.